Marcus, a site reliability engineer, lists the plugin catalogs that claude.ai offers him in Claude Code. One entry has a repository address printed with it, and he is about to add it with the same flag he used for his organization's library.

That entry takes the ordinary route. The `From claude.ai:` section of `claude plugin marketplace list`, which applies where plugins sync from a claude.ai account, can include git-based marketplaces shared through claude.ai, and it prints a source for each of them. Those are added by their source, without `--claudeai`. If the printed source is `your-org/plugins`, Marcus runs:

```bash
claude plugin marketplace add your-org/plugins
```

In a session, `/plugin marketplace add` takes the same source. The `--claudeai` flag is for claude.ai marketplaces added by name, such as `claudeai-organization-library`, on Claude Code v2.1.273 or later.